Every project at Jonas's web agency uses pnpm, and he does not want a setup assistant to pick a different package manager without telling him. The `/new-sdk-app` command, found in the agent-sdk-dev plugin of Anthropic's claude-plugins-official repository, builds a check for this into the way it creates a Claude Agent SDK application.

Tooling choice is the fifth and last requirement question. Claude is told to let the user know what tools it will use and to confirm that these are the tools the user wants, since someone may prefer pnpm or bun over npm, for example. It must then respect those preferences when carrying out the requirements. For Jonas, the step is simple: when Claude names its planned tools, he answers that he wants pnpm, and the command directs Claude to follow that choice during setup.